**Q: What happens when an OpusClip rep types `/renewal-analysis`?**

`/renewal-analysis` is a Claude Code skill, a packaged process with its instructions included, that OpusClip's revenue team built and keeps in a shared GitHub repo. When someone runs it, Claude Code shows a checklist of three things to upload: the contract PDF, an admin dashboard screenshot, and the user export CSV. Minutes later, according to Anthropic's case study, the team has a structured renewal brief containing a health scorecard, a risk assessment, pricing options, and call prep scripts. Before Claude Code, renewal prep at OpusClip meant hours of manual work per account.